If an application reuses cached content on the Claude API every couple of minutes, that content stays cached, because every use renews its lifetime free of extra charge. The window being renewed is the 5-minute default lifetime of prompt caching. When the gaps between requests run longer than that, a developer can choose the 1-hour cache duration instead. That longer option is opt-in and is billed at additional cost.